**The sequence of an NCR after the finding is captured**

Once a finding has been recorded, the ncr-writeup skill in Anthropic's Claude for Manufacturing plugin moves Claude through Steps 2 to 7 of a nonconformance report (NCR).

**Step 2, cite the requirement.** The citation names the document, the locator within it, the characteristic and the stated value, taken from the revision the part was built to and not from the current one.

**Step 3, scope the quantity.** Work order quantity, lot and production window are the inputs. The reasoning runs outward from the suspected mechanism, with its assumption stated. Gaps in traceability widen the scope and are explained, and the scope is never trimmed for a better-looking number.

**Step 4, locate the parts.** The consolidated workbook is read first: `inventory`, with a row per part per location, for on-hand stock, and `production_output` for parts still at the machine. In-transit and at-customer quantities come from shipment records, through the ERP when it is connected.

**Step 5, recommend containment.** This happens before the root cause is known, to stop the damage. Every entry has an action, a blank owner awaiting assignment, and an `urgency` value (`immediate`, `same_day`, `routine`) that sorts the table.

**Step 6, search history.** Prior NCRs and CAPAs (corrective and preventive actions) on the same part, defect, process and supplier are searched now, unprompted, since detection is the only time anyone is looking. The report says whether the earlier fix held.

**Step 7, draft the escape notification.** If suspect parts were placed at or past a customer, the notification is the immediate next output, with the required content and the contractual clock at the top. The window is 24 to 48 hours, and the skill rates missing it as worse than the defect.